**Severity tiers classify causes, not conversations**

Claude models with preserved thinking (Claude Fable 5.2, Claude Mythos 5.2, Claude Fable 5.1, Claude Mythos 5.1, Opus 5.5 and later, Sonnet 5.5 and later, and Claude Haiku 5.5) bind each `thinking` block to the system prompt, tools and messages before it. A change to any of that content is a prefix edit, and it invalidates the thinking that follows. Migration work sorts the sources of such edits into five severity tiers:

- Tier 0, fine: not an edit, such as a `cache_control` marker or a retry.
- Tier 1, accidental: a system prompt re-rendered with the date.
- Tier 2, fixable: a per-turn reminder injected and then stripped.
- Tier 3, recurring: rolling truncation or tail-kept compaction.
- Tier 4, stop: pruning old tool results to save cost.

The tier belongs to the mechanism. Rolling truncation is Tier 3 whether it strikes a conversation at turn 8 or turn 80, and a transcript that suffers both truncation and a re-rendered system prompt holds two causes with two tiers, without having a tier of its own.

Ranking therefore has two keys in a fixed order. Tier is the primary key. The amount of reasoning lost is the secondary key, and it compares only causes that share a tier, for example two Tier 2 causes.

Lost reasoning is worth measuring even when requests succeed. If an application has the Claude API drop mismatched blocks through `drop_block`, it pays nothing for the dropped blocks, yet a model such as Claude Fable 5.2 re-creates the reasoning that it can no longer read, and output tokens can rise as a result. Tiers 0 to 2 are one-time fixes, while Tiers 3 and 4 keep costing on every conversation that reaches them.